**`listen.tls` and `listen.public_url` in Claude apps gateway**

`listen.tls` lets the Claude apps gateway's own listener serve HTTPS. It's one of two ways to serve `public_url` over HTTPS in production, and the other is a TLS-terminating ingress in front of plain-HTTP replicas. `listen.public_url` must be set in both cases. The gateway doesn't refuse plain HTTP, so providing HTTPS is the operator's job. The identity provider (IdP) must serve HTTPS in production as well, and `Strict-Transport-Security` should be set at the ingress.